A program manager needs one view that shows department heads how their teams are taking up AI. The engineering queue is long, and he wonders whether a small program team could build the thing itself.

Jamf's AI program team did this with Claude, according to Anthropic's case study of the company. It built an interactive AI Department Scorecard in roughly eight hours, and all 16 department leaders reviewed it weekly. The scorecard processed data from Okta, Jamf's learning management system, usage reports and Jira into a self-contained HTML dashboard. The case study says the alternative would have been an engineering ticket and an estimated two to four weeks of development. Among the decisions it drove, the scorecard helped Jamf redistribute licenses to employees who needed them.